**Q: Where did "EcoFlow Pro" and all those carbon numbers in the cookbook output come from? I can't find a product data file.**

The workers made them up as example copy. In the sample run of the Claude Cookbook orchestrator-workers tutorial (December 19, 2024), the task given to the orchestrator LLM and passed to the worker LLMs was "Write a product description for a new eco-friendly water bottle". The context argument added only a target audience and three key features.

None of that input contained the name "EcoFlow Pro", the model number EF-750-INS, certifications such as ISO 14001, or the figure of 2.8 kg CO₂e per unit. Those specifics appeared only in the generated text. Read them as a demonstration of the technical style, because they are not supplied or real product data.